**Okta, Entra ID and the loopback port for bootstrap sign-in**

Identity providers such as Okta require an exact port match, while Entra ID accepts any loopback port. That difference matters because Claude Desktop, by default, picks a free port for each sign-in redirect when authenticating to a bootstrap server (the organization's HTTPS configuration endpoint). For an exact-match provider, choose a fixed port and register `http://127.0.0.1:<port>/callback`, or `http://localhost:<port>/callback` when `redirectHost` is set to `localhost`. With Entra ID, specify nothing. The fixed number is entered as the integer `redirectPort` in the `bootstrapOidc` object (version 1.10628.0 onward).